With a phone stopwatch and five terminal tabs, a developer of a grant-writing helper has been timing Claude replies manually. A short loop in the Claude Python SDK replaces that routine. It varies only effort, the setting for how many tokens Claude spends on a response, so the rest of the request stays constant.

```python
import time
import anthropic

client = anthropic.Anthropic()
prompt = "Suggest a structure for a library literacy grant proposal."

for effort in ("low", "medium", "high", "xhigh", "max"):
    started = time.monotonic()
    response = client.messages.create(
        model="claude-opus-5-6",
        max_tokens=16000,
        output_config={"effort": effort},
        messages=[{"role": "user", "content": prompt}],
    )
    seconds = time.monotonic() - started
    details = response.usage.output_tokens_details
    thinking = details.thinking_tokens if details else 0
    output = response.usage.output_tokens
    print(f"{effort}: {output} output, {thinking} thinking, {seconds:.1f}s")
```

Each printed line gives output tokens, thinking tokens and seconds for one level, with `time.monotonic()` doing the timing. Levels that the chosen model lacks should come out of the tuple first, and because runs vary, the loop is best repeated over many real prompts.